`ShoppingSessionState` and `MerchantSessionState` hold records from which anthropics/commerce-agents fills in UI components. The shopping agent's components join from `ShoppingSessionState.seen_products`, from the cart, or from an order read. The merchant agent's components join from `MerchantSessionState.latest_snapshot`, `seen_series`, `seen_campaigns`, `seen_analyses`, `seen_listings`, and `seen_changes`. One merchant hook, `enrich_change_preview`, does a further check: it removes model text whose currency or weekday disagrees with the change record.